# Annotated listing: a minimal MCP connector request in Python

The listing below uses the MCP connector, the beta feature that links the Messages API to remote Model Context Protocol (MCP) servers. It enables all tools of one server with default configuration.

```python
client = anthropic.Anthropic()

response = client.beta.messages.create(
    model="claude-opus-5-6",
    max_tokens=1000,
    messages=[{"role": "user", "content": "What tools do you have available?"}],
    mcp_servers=[
        {
            "type": "url",
            "url": "https://example-server.modelcontextprotocol.io/sse",
            "name": "example-mcp",
            "authorization_token": "YOUR_TOKEN",
        }
    ],
    tools=[{"type": "mcp_toolset", "mcp_server_name": "example-mcp"}],
    betas=["mcp-client-2025-11-20"],
)

print(response)
```

**`client.beta.messages.create`.** The call goes through the Python SDK's beta namespace.

**`mcp_servers`.** This array is the first of the connector's two components, and it says how to connect. Three string fields are mandatory in each entry. `type` currently accepts only `url`. `url` has to begin with `https://`. `name` is a unique identifier for the server.

**`tools`.** The second component, the MCP toolset, sits here and governs which tools are enabled and with what settings. Its `mcp_server_name` repeats `example-mcp`, which satisfies the rule that exactly one toolset references each server name. Because nothing else is set, all of the server's tools are on with their defaults.

**`betas`.** This basic example passes `mcp-client-2025-11-20`. The beta header listed in the feature's metadata is a different value, `mcp-client-2026-11-21`. An earlier version, `mcp-client-2025-04-04`, is deprecated.